**Q: My Task 4 charts came out as a zip. What does the initiating-coverage skill have Claude do with that archive when it's time to build the report?**

Claude extracts it first. Step 1a of the Task 5 (Report Assembly) workflow, in the equity-research plugin of Anthropic's anthropics/financial-services repository, says to locate `[Company]_Charts_[Date].zip` and extract all of its contents into a working directory before proceeding. The name `task4_charts/` is given as an example. Two checks follow the extraction: Claude verifies that 25-35 PNG files were extracted, and it verifies that `chart_index.txt` is present.